An aquarium-supply retailer is testing new upsell instructions for its Claude shopping assistant and wants only the pricing team touching them until launch. Nobody ever set up a separate area, so the folder went to the place that the account started with.

These instructions are a custom Agent Skill, and they now live in the Default Workspace on Claude Platform. That location does not isolate them. Every service account, and every user whose organization role allows API access, can use the Default Workspace in addition to any workspace they were added to. Any API key with access to a workspace can read, use and delete all custom Skills uploaded there.

The fix is to create a dedicated workspace for the pricing team's Skill, upload it there, and reach it only with keys scoped to that workspace.